The `iat`, `nbf`, `exp`, and `jti` claims describe the lifetime and identity of a Claude Tag identity token, the JWT used in Federated agent access. `iat` records when the token was issued, in seconds since the Unix epoch. `nbf` falls 15 seconds before `iat`; this is current behavior that may change, and libraries check it automatically. `exp` comes 10 minutes (600 seconds) after `iat`. `jti` is a unique ID for the token.